# Incident write-up: blank replies from a calculator bot

**What happened.** A Python bot built on the Claude Messages API with `claude-opus-5-6` showed users nothing after some tool calls. Its code treated `stop_reason: "end_turn"` as permission to print every text block. That value is the most common stop reason and marks a natural completion, but these responses had no content blocks to print.

**Diagnosis.** The responses matched a known pattern: exactly 2–3 tokens, no content, `end_turn`, and typically arriving after tool results. It has two common causes, and the bot had both. It appended a text block reading "Here's the result" directly after each `tool_result` block. Its retry logic also sent Claude's finished response back with nothing added.

The extra text put user input after every tool use in the history, and Claude matched that pattern by ending its turn. The retries failed because Claude had already determined that the turn was complete.

**Primary fix.** The user message now holds the tool result alone:

```python
{"role": "user", "content": [
    {"type": "tool_result", "tool_use_id": "toolu_123", "content": "6912"}
]}
```

**Last-resort fix.** For any empty response that survives the structural change, the bot adds a fresh user message and calls again:

```python
if response.stop_reason == "end_turn" and not response.content:
    messages.append({"role": "user", "content": "Please continue"})
    response = client.messages.create(
        model="claude-opus-5-6", max_tokens=1024, messages=messages
    )
```

**Caveat recorded for later.** The bot does not use async tools. If it adopts them, `end_turn` can arrive while a tool call is still running, and the "Please continue" message must not be sent in that state.